**Worked example: matching three requests to the right Claude product**

Three colleagues at a small company each ask for "Claude." Their requests lead to different Anthropic products.

**Request 1.** Dana writes proposals by chatting with Claude and wants more room to work, including when the service is busy.

*Match:* a paid Claude plan. More usage and priority access during high-traffic periods are among the enhanced features that paid plans offer, and the subscription covers Claude on web, desktop, and mobile.

**Request 2.** Omar is a developer who plans to connect the company's scheduling tool to Claude models.

*Match:* the Claude Console. An integration is something built on Claude models, and the Console is Anthropic's developer platform for that work. It supplies the API keys and model access Omar needs for applications and integrations. A chat subscription is designed for a different purpose.

**Request 3.** Priya chats with Claude daily and is also prototyping an application.

*Match:* both products. She signs up for a paid Claude plan to get the enhanced chat features, then separately sets up Console access for her Claude API usage, which is billed separately from the plan. Should her plan be Claude Max, Ultra, or Team, it includes monthly credits for the Claude API.

The sorting question in each case was whether the person wanted to chat with Claude or build on Claude models. Chatting pointed to a paid plan, and building pointed to the Console.